**A readable label for a settings screen**

Oluwaseun builds a tutoring app whose settings screen shows teachers which Claude model is in use. The screen currently prints a raw identifier, and he has written string-splitting code to turn hyphens into spaces and capitalise the words.

He can read the label from the Claude Models API instead. Its Get a Model endpoint, `GET /v1/models/{model_id}`, returns a `ModelInfo` object, and the example response carries the identifier and the readable name in separate fields:

```json
{
  "id": "claude-opus-5-5",
  "display_name": "Claude Opus 5.5",
  "lifecycle": "active",
  "line": "opus"
}
```

This excerpt leaves out the other fields. In the example, the model with ID `claude-opus-5-5` has the display name Claude Opus 5.5, its `line` is `opus` and its `lifecycle` is `active`. Oluwaseun shows `display_name` to teachers and keeps `id` for his code.